In the Python SDK, `client.beta.organization.claude_tag.bundles.credentials.create` adds a credential to a Claude Tag Bundle so that Claude can call an outside service from Slack. It is part of the Claude Tag API (beta, Claude Enterprise only). For a `bearer` credential, write the header's complete `value`, including any scheme such as `Bearer`.

```python
import os
import anthropic

client = anthropic.Anthropic()

secret = os.environ["BILLING_API_KEY"]

credential = client.beta.organization.claude_tag.bundles.credentials.create(
    "capp_011CZkZjLP1cWxj5EtMmdgbq",
    display_name="Billing API",
    allowed_hosts=["billing.example.com"],
    auth={
        "type": "bearer",
        "headers": [{"name": "Authorization", "value": f"Bearer {secret}"}],
    },
)

print(credential.id)
```